**Q: Only getting 20 collaborators back from the Claude Compliance API. Can I ask for more at once?**

Yes, up to 100. Twenty is the default for `limit`, the optional query parameter that sets the maximum number of results on the List project collaborators endpoint. It accepts values from a minimum of 1 to a maximum of 100. To request the largest page:

```bash
curl "https://api.anthropic.com/v1/compliance/apps/projects/$PROJECT_ID/collaborators?limit=100" \
    -H 'anthropic-version: 2026-10-21' \
    -H "Authorization: Bearer $ANTHROPIC_COMPLIANCE_API_KEY"
```

A project with more entries than your `limit` needs further requests. Check `has_more` in the response and pass `next_page` as the `page` query parameter to continue.